Reading an advisor's guidance on the event stream requires choosing a model that returns plaintext, such as Claude Opus 4.8, provided your agent's model can pair with it; some pair solely with redacted-result advisors. Choose `claude-opus-5-6` instead and your client gets the placeholder `[{"type": "redacted"}]` everywhere, though the agent still sees everything server-side. In Claude Managed Agents (beta, no advisors on Amazon Bedrock), this visibility is the advisor model's policy, mirroring the result variants of the advisor tool on the Messages API.